**Q: I've got one Claude agent handing work to a few helper agents, and I'd like them all to act like the clock is ticking. How do people tell a team of agents that time counts?**

Look at the Claude Cookbook recipe "Multi-agent teams under latency pressure and budgets" (September 2026, by Eric Loreaux). It provides starter code for a lead-and-helpers team, meaning one lead agent working with helper agents, and the team has a shared wall-clock that tracks real time. On top of that clock, the recipe offers two ways to make time matter to the agents. The first is a time-matters sentence, a statement telling the agents that time is important. The second is a latency budget placed on the clock line, next to the time the agents see.